**Can I find out which Claude Code version is running my session before sending the first turn? I'd like to log it at startup.**

Read `claude_code_version` from the result of `initializationResult()` in the TypeScript Agent SDK. It names the Claude Code version of the process that runs the session's turns, and it matches the value in the `SDKSystemMessage` init message, so you have the CLI version before the first turn.

The field needs Agent SDK v0.3.296 or later, the release that bundles Claude Code v2.1.296. If it comes back `undefined` and you have set the `pathToClaudeCodeExecutable` option to your own binary, point that option at Claude Code v2.1.296 or later.